At `xhigh` or `max` effort, a compaction request to Claude Opus 5.6 calls for a limit of 64,000 tokens or more, together with a streamed response. At other effort levels, 16,000 is the floor. These values give the model room to write its summary of the conversation under compaction, a beta feature. The parameter that holds the limit is `max_tokens`. Java and PHP developers write it as `maxTokens`, while C# and Go developers write `MaxTokens`.